A retail chain runs the link between Claude and its inventory servers in several places: two Kubernetes installs sharing a cluster, a Linux host with a second host added beside it, and a stopped test deployment. The engineer auditing trusted certificates wonders which ones to count.

After a setup token is revoked on a Claude Enterprise MCP tunnel, the check of its certificate authorities (CAs) covers every install. She prints a CA fingerprint for each, including stopped installs and any that share a cluster or host. On Helm she uses each install's own name and cluster context. On Docker Compose she uses each install's own deployment directory.

The added host uses its first host's CA, so it contributes no separate fingerprint. The CA of a forward proxy isn't expected among those listed. An Owner then compares her fingerprints with **Certificates** on the tunnel's page in claude.ai.